# Decision Guide: From Request to Query Shape in `/write-query`

The Data Analyst plugin's `/write-query` skill, in Anthropic's anthropics/knowledge-work-plugins repository, has Claude begin by reading a request for six elements: output columns, filters such as time ranges, segments and statuses, aggregations such as GROUP BY operations, counts, sums and averages, joins, ordering, and limits such as a top-N or a sample. The rules for writing the SQL then settle several design choices. The skill's cohort example is a request in which such choices can arise:

```
/write-query Cohort retention analysis -- group users by their signup month, then show what percentage are still active (had at least one event) at 1, 3, 6, and 12 months after signup
```

**Does the query have multiple logical steps?** If so, it uses CTEs (WITH clauses) for readability. Each logical transformation or data source gets a CTE of its own, and each CTE gets a descriptive name. The skill offers `daily_signups`, `active_users` and `revenue_by_product` as models.

**Does it combine tables?** The JOIN type must be the appropriate one. When INNER JOIN is correct, LEFT JOIN is not used in its place.

**Is the relationship many-to-many?** The skill calls such joins exploding joins and tells Claude to be mindful of them.

**Does a subquery have a large result set?** In that case `EXISTS` is preferred over `IN`.

**Is a correlated subquery, one that refers to the outer query, under consideration?** It is avoided when a JOIN or a window function does the job.